**A coworker says that under zero data retention, the API for Claude's Slack settings turns strictly read-only. True?**

Close, but not exact. Zero data retention is one example of what the Claude Tag API calls a restricted compliance configuration. An organization in that category is held to two HTTP methods, `GET` and `DELETE`. Every other method is off limits.

"Read-only" is therefore the wrong label, since `DELETE` requests remain allowed. The limit also isn't unique to zero data retention: it covers any organization with a restricted compliance configuration. It applies on top of the basic requirement that the Claude Tag API, currently in beta, is available only to Claude Enterprise organizations. Claude Tag is the product in which people mention Claude in a Slack channel and Claude replies in the thread.